**Reading the cost and capability sections of a smart report**

Smart reports, a Claude Enterprise feature that is off by default, analyze a sample of a team's transcripts and describe the work getting done and what it costs at list price. Two of the report's sections look at where money goes, and three describe the kind of work people do with Claude.

On the money side, *Most expensive sessions* lists where spend concentrates. *Inefficiencies* counts two kinds of sessions, those that produced nothing usable and those that were personal or off-topic, and attaches their cost. Inefficiencies is shown only as an aggregate count and cost. It has no session summaries and no drilldown, so a reader learns how many such sessions there were and what they cost, and cannot open them.

On the capability side, *Complex, autonomous work* shows the sessions that score highest on four measures:

- task complexity
- time saved
- how long Claude worked on its own
- the expertise required

*New to the organization* shows work that was new to the organization, and *Automating their own work* shows work that people have automated for themselves.

An admin who wants to know where the largest costs sit turns to Most expensive sessions, while one who wants the total spent on sessions with no usable result reads Inefficiencies. A department head looking for demanding tasks that Claude carried out with long stretches of independent work starts with Complex, autonomous work.

These sections support understanding adoption and planning investment in Claude. Smart reports aren't designed for evaluating individual performance or making employment decisions, and should not be used that way.